**My browser executor ran a call where no tab opened and nothing downloaded. Should I send `"state_changes": []`?**

No. In the Claude Messages API (`POST /v1/messages`), leave the field out when there is nothing to report. `state_changes` is an optional array on the `browser_state` block that goes inside `tool_result` content after a browser toolset call. It lists the tabs opened and the download state changes that happened during that call. The array needs at least 1 entry and allows at most 200, so an empty list is not a valid way to say that nothing happened.

```json
{
  "type": "browser_state",
  "tabs": [{"tab_id": "tab-1", "title": "Example", "url": "https://example.com", "active": true}]
}
```

That block reports one open tab and no changes.